**Our permissions all live in AWS IAM. Can Claude Managed Agents fit that?**

*I thought Managed Agents meant an Anthropic-run service with an Anthropic invoice, which procurement would rather avoid. Has that changed?*

Amazon Bedrock offers the arrangement you want. Claude Managed Agents launched there in beta on December 1, 2026. On Bedrock, AWS is the operator of the service, AWS bills you for your usage, and AWS IAM controls who has access.

That answers both of your points: access is governed through the IAM setup your team already works in, and the usage charges come from AWS. Plan around the status as well, because the Bedrock launch was a beta.